A structural map of a legacy system, showing its 5–12 major functional domains, which files belong to each and how the domains depend on one another, arrives as a markdown table plus a Mermaid `graph TD` with `subgraph` clusters and roughly 40 edges at most. Paths in it are repo-relative, and dangling references are flagged. A `legacy-analyst` subagent produces it, working alongside a second `legacy-analyst` and a `security-auditor` in the deep-analysis step of the code-modernization plugin's `modernize-assess` command, which combines the three results after all have finished.